**`pivot.claude.ai` in Safari's Develop menu**

`pivot.claude.ai` is the host under which the Claude Office add-in appears in production when Safari Web Inspector is attached on macOS; otherwise the host is your configured domain. According to the debug command of Anthropic's `claude-for-msft-365-install` plugin, you find it through Safari → Develop → *[your machine name]*. The alternative is to right-click inside the add-in's task pane and choose **Inspect Element**. Having the Office app running is not enough: the task pane itself must be open before it is listed under the Develop menu.